**The cross-session messaging inbox socket**

The inbox socket used for Claude Code's cross-session messaging gained a time limit in version 2.1.243. It closes connections that send no complete line within 30 seconds. As a result, scripts that post to the socket should connect once their data is ready.